Two kinds of clutter build up over a lengthy Claude API session: tool results that are no longer useful, and the sheer volume of past turns. Each has its own remedy. To remove the stale tool results, use context editing. To keep the loop from dragging all of its history along, use automatic compaction, which works from a threshold. These two features are Claude Platform's context lifecycle levers, and short sessions gain little from them.